Seeing the same failure twice is normal for a dynamic workflow run in Claude Managed Agents (beta). When a run ends with `result.type: "error"`, its error is reported first on `workflow_run.error` and then again in the final result. A client that drops its record of the run at the first report would receive one more event for a run that it has forgotten. The point at which to stop following the run is `workflow_run.status_ended`.